**How a Firm Activates the Schwab Advisor Services Connector for Claude**

These steps apply to an advisory firm that wants to bring Schwab Advisor Center® information into Claude through the Schwab Advisor Services connector, which appears in the Claude marketplace.

1. **Confirm that the connector applies to you.** It is offered to advisors who custody with Schwab Advisor Services, and it is marked for professional use only.

2. **Call Schwab.** Activation for a firm begins by contacting Schwab at 1-800-647-5465 and choosing option 4.

3. **Obtain a principal's approval.** A firm principal will be required to approve the firm's activation.

4. **Know what access the connector gives.** The connector reads information that is available through Schwab Advisor Center, such as position details, transaction information and alerts. Its access is read-only. The user data access permissions that your firm has established are respected when data is reached through the connector.

5. **Review every answer.** The connector's listing warns that AI-generated outputs may be inaccurate or incomplete. It also assigns the duty to check them: "You are solely responsible for reviewing and verifying all responses and information." An advisor who asks Claude about a client's positions or transactions therefore needs to verify the response.